**Q:** I've run several Claude Desktop rollouts. With memory migration enabled for our Claude Enterprise move, should I tell users that everything in memory is copied verbatim?

**A:** Tell them the notes are copied word for word, but with exclusions. Among other things, the copy from Claude (third-party), the app on your cloud provider, leaves out:

- the user's **Instructions for Claude**
- a note with the same name as one already in Claude Enterprise on that computer
- memory that Claude can't confirm belongs to your organization
- the memory of a project whose memory Claude Desktop has already started to move to the user's Claude account

That list isn't exhaustive. Claude also copies no memory for a user whose **Use memory in sessions** toggle is off in Claude (third-party) when the copy runs.